Whether a new admin credential works on Claude Platform shows in the status of one list request. Status 200 confirms it, and an empty result does not change that. Status 401, 403, or 404 says listing is not possible with this key, so first rule out a partially sent key, then retry with another newly created Console Admin API key. Should that second key draw 403 or 404, the organization does not have the beta Safety Cases API available. For the test, the key is set as `ANTHROPIC_ADMIN_KEY`.